**Q: I need to sign up for a Lacuna account before Claude can use the Lacuna Research tools, right? And can those tools change anything?**

No on both counts. The Claude marketplace listing for the Lacuna Research connector states, "All tools are read-only and accessible without an account." Read-only means that the tools retrieve information and do not write or modify it. The statement applies to every tool in the connector, from `search_lacuna` to lookups such as `get_paper`. You can therefore have Claude search Lacuna's machine learning and AI literature without registering an account for the tools first.